The Defense.com Threat Analysis plugin for Claude has three training and awareness tools in addition to the ones that run its interactive training sessions. They are `generate_training_questions`, `get_training_for_threat` and `get_security_awareness_brief`. All three appear in the tool list on the plugin's Claude marketplace page, next to session tools such as `start_training_session` and the tools that query threats in a Defense.com portal.